Customers of a prepaid manuscript-formatting service buy credit, and the developer copies each balance straight into the session's spending cap, expecting the bill to stop at exactly that figure.

A session budget in Claude Managed Agents isn't exact when dynamic workflows (beta) are in use. A workflow run executes a program the agent wrote to run many agents, each in a session thread. When the session reaches its budget, every open run pauses, but each thread first completes the model request it had already started. A run can therefore pass the budget by one request for each working thread: with 30 threads busy, up to 30 requests finish past the line.

To stay inside a customer's credit, the developer can set the budget somewhat below the balance. The amount is in cents, so "500" means $5.